**Troubleshooting: a C# tool runner never executes the tool after `PushMessages()`**

**Symptom.** An application using the beta tool runner in the C# SDK adds a style reminder on each tool-call turn. Afterward the weather tool stops running and the conversation goes nowhere.

**Cause.** The loop pushed only the reminder. Any call to `PushMessages()` or `SetParams()` in the loop body hands that turn to your code: the runner leaves its tool calls unexecuted and does not append the assistant message or results as it normally would. The missing pieces must come from you.

**Fix.** Execute the tool, then push three messages in order: the assistant turn, the tool result, and the reminder. Here `getWeatherTool` is the tool defined earlier in the program.

```csharp
var runner = client.Beta.Messages.ToolRunner(
    new MessageCreateParams
    {
        Model = Model.ClaudeOpus5_6,
        MaxTokens = 1024,
        Messages = [new BetaUserMessageParam { Content = "Is it raining in Seattle?" }],
    },
    [getWeatherTool],
    maxIterations: 10
);

await foreach (var message in runner)
{
    var toolUseBlock = message
        .Content.Select(block => block.TryPickToolUse(out var toolUse) ? toolUse : null)
        .FirstOrDefault(toolUse => toolUse is not null);

    if (message.StopReason != "tool_use" || toolUseBlock is null)
    {
        continue;
    }

    var toolResult = new BetaToolResultBlockParam(toolUseBlock.ID)
    {
        Content = await getWeatherTool.ExecuteAsync(toolUseBlock, default),
    };

    runner.PushMessages(
        new BetaAssistantMessageParam
        {
            Content = new BetaMessageContentParam(
                JsonSerializer.SerializeToElement(
                    message.Content.Select(block => block.Json).ToArray()
                )
            ),
        },
        new BetaUserMessageParam { Content = new List<BetaContentBlockParam> { toolResult } },
        new BetaUserMessageParam { Content = "Answer in one sentence." }
    );
}
```

**Points to verify.** The guard uses `continue` and touches nothing when the stop reason differs from `tool_use` or no tool use block exists, which lets the loop finish normally. The result block is constructed from `toolUseBlock.ID`. The assistant content is rebuilt by serializing the `Json` of every block in the response. The `maxIterations: 10` argument caps the loop.